**Finding out which settings a laptop actually obeys**

Lucía is troubleshooting an editor's laptop that only runs Claude Desktop, connected to the newsroom's Claude apps gateway. Several administrators have delivered policy to it over the years, and she has been guessing which copy Claude Code uses by editing one at a time.

The Agent SDK answers this directly. On that machine she calls `resolveSettings()`, finds the `managed` entry in the `sources` list it returns, and reads `policyOrigin`. The value is `plist`, `hklm`, or `file`, and it names the selected client-side source. A managed-preferences plist on macOS or an HKLM policy on Windows outranks the `managed-settings.json` file.

The named source must carry the snippet of `forceLoginMethod`, `forceLoginGatewayUrl`, and `parentSettingsBehavior: "merge"`. Claude Code reads that last key, the opt-in for settings Claude Desktop passes at startup, only from the selected source. Lucía gets `plist`, so she mirrors all three keys there.